**Q: Checking my understanding: when Claude verifies its own change, the proof is supposed to be the raw tool output and not Claude's word that it passed?**

A: Correct, according to the feedback-loop play in Anthropic's AI-native SDLC playbook, which has a session check its own work before a person sees it. The evidence is the literal output of `make test`, the build log, or the screenshot diff that Claude ran and pasted, so it originates in the toolchain. It lands in two places. One is the session transcript, which the OpenTelemetry export forwards to the organization's observability stack. The other is the pull request's check run, visible to the reviewer and to any later auditor. Because the mechanical evidence is already attached, the code owner who approves the PR can concentrate on intent and risk.